**A background agent that narrates to nobody**

An overnight data-cleanup agent on the Claude API announces each step before calling a tool, and only its final result is ever read. Those announcements take time to generate. Telling the agent to skip them may shorten the run, yet the gain is not guaranteed to be free. On long tasks, writing such remarks can help the model stay on course, so dropping them may lower quality. Treat the "no commentary between tool calls" instruction as an experiment, and let an eval of task quality decide whether it stays.